Getting a fresh shell in Anthropic's beta Managed Agents API takes a call that executes no command at all. The runner-side bash session is persistent, and rebooting it is done by leaving out `command` and setting one boolean to true. Later calls that omit the boolean then run in the new session. The boolean is `restart`, an input of the `bash` tool in the `agent_toolset_20260401` toolset.

```json
{ "restart": true }
```